The Zoom plugin is a partner-built Claude plugin for planning, building and debugging Zoom integrations, kept under `partner-built/zoom-plugin` in Anthropic's `knowledge-work-plugins` repository on GitHub. Its Meeting SDK Electron skill contains a page titled "High-Level Scenarios", stored at `skills/meeting-sdk/electron/concepts/high-level-scenarios.md`. That page outlines four kinds of desktop app: a desktop internal meeting client, a compliance-focused recorder assistant, a support operations dashboard, and an AI-assisted desktop meeting copilot.